After a year on a hospital-scheduling side project, Léa finds that Claude Code's running list of saved notes has become a wall of paragraphs, and an error says it is over its read limit. Her first idea is to chop off the bottom third.

A rewrite preserves more. The file is `MEMORY.md`, the auto memory index, and only its first 200 lines or 25KB load at session start. Léa can let Claude rewrite it, or ask it directly to do three things: keep one line per entry, move detail into topic files, and merge or drop stale entries. A request could read:

```text
Rewrite MEMORY.md with one line per entry. Move detail into topic files, and merge or drop stale entries.
```

She can also trim the index by hand if she prefers to choose what stays.